**How do I start a message thread on the Claude API?**

Build your first Messages API request exactly as you would with no thread, including the full `messages`, your `system` prompt and your `tools`. Then add one field to the `POST /v1/messages` body:

```json
"thread": {"type": "create"}
```

Message threads are in beta, so send the beta header `message-threads-2026-08-12` too. This first call is the create request. The API stores the conversation, Claude's reply included, under the `id` of the response. Save that `id`, because the next request names it as `previous_message_id` to carry on without resending the history. Keep the messages and the reply in your own storage as well, in case the thread has to be rebuilt.